**Asking Claude for a bounded list of objects in Ruby**

To describe a response that holds three to five items, each one a nested model, the Anthropic Ruby SDK needs two classes and one array field. Define the item as its own `Anthropic::BaseModel` subclass, then add a field on the outer class with `min_length: 3` and `max_length: 5`. The type that marks that field as an array of the item class is `Anthropic::ArrayOf`. The outer class can then be passed to `output_config` for structured outputs.

```ruby
class FamousNumber < Anthropic::BaseModel
  required :value, Float
  optional :reason, String
end

class Output < Anthropic::BaseModel
  doc "some famous numbers"

  required :numbers, Anthropic::ArrayOf[FamousNumber], min_length: 3, max_length: 5
end
```